**The diff view: comments and Compare against**

The diff view in a Claude Code cloud session shows the session's changes and supports two actions. You can leave inline comments on specific lines, and you send them to Claude with your next message. You can also change the comparison. By default the session's changes are compared with its base branch, and **Compare against** lets you pick any other branch in the repository.